Before approving an AI agent near production, a head of engineering wants to know exactly what it can touch. The fictional `ONCALL.md` in anthropics/oncall-kit's run1-webshop example gives a read-only guarantee: "This agent never changes the state of any monitored system." Humans perform all mitigation.

The policy lists the agent's only outputs: messages in the channel; entries in the log files `lessons.md`, `paging-log.md` and `eval/shadow-log.md`; updates to the "Checkout weather" canvas, opted in 2026-07-06; proposed diffs as PRs; and pages.

New alert rules follow the same approach. Proposals come as paste-ready Grafana alert-rule YAML, and the install mode is **human installs**, the default, under which the kit stays fully read-only. Someone on the team would install any proposed rule.